Every month the operations lead at a biotech company asks how close each scientist is to their Claude cap, and a developer wants a short Python script to print the answer. The company is on Claude Enterprise, so the Spend Limits API can list each member's effective monthly limit (the one that actually applies) and period-to-date spend.

With an Enterprise Admin API key holding `read:spend_limits` in `ANTHROPIC_API_KEY`, the Python SDK call is:

```python
client = anthropic.Anthropic()

effective_limits = client.beta.organization.spend_limits.effective.list(limit=20)

for effective_limit in effective_limits:
    scope = effective_limit.scope
    if scope.type == "user":
        amount = effective_limit.amount or "unlimited"
        print(f"{scope.user_id}: {effective_limit.period_to_date_spend} of {amount}")
```

The check on `scope.type` keeps user rows before reading `scope.user_id`. A null `amount` on an effective row means no limit, so the script prints "unlimited". Monetary values are strings in minor units of the billing currency (cents for USD). The loop covers all members because the SDK pages automatically.